`effective.list`, found under `client.beta.organization.spend_limits` in the Python SDK, returns an iterable of Claude Enterprise members' effective spend limits from the Spend Limits API.

```python
client = anthropic.Anthropic()

effective_limits = client.beta.organization.spend_limits.effective.list(limit=20)

for effective_limit in effective_limits:
    scope = effective_limit.scope
    if scope.type == "user":
        amount = effective_limit.amount or "unlimited"
        print(f"{scope.user_id}: {effective_limit.period_to_date_spend} of {amount}")
```

The loop confirms that `scope.type` is `"user"` before it reads `scope.user_id`. It substitutes `"unlimited"` when `amount` is null, because null in an effective row means no limit. The call needs an Enterprise Admin API key with the `read:spend_limits` scope, read here from `ANTHROPIC_API_KEY`.